Only one configuration edit is exempt from the setup file's request to leave a deployed Amazon S3 Case bucket alone in Enterprise Frontier Safeguards (beta). Changing the bucket's own notification settings isn't it, and Anthropic recommends against using them to learn about new Safety Cases, its requests that your team investigate messages. The exception is the CloudFormation setting for keeping Safety Cases, Safety Notices and responses longer than the default, `ReviewExpiryDays`.